A developer might expect the Claude Messages API to time out a tool call that has been running too long, or to list the calls that are still open. It does neither, and no connection stays open while the application waits for a slow tool. The state of each call is read purely from the conversation that the application sends. These limits describe the API's role in async tools, the feature for answering slow calls at once and sending their results later.